**I assumed the agreement-workflows skill in the Propper plugin is a set of automations that sends agreements to signers for me. Have I got that right?**

No, the Claude marketplace listing describes it differently. In the Propper plugin, agreement-workflows provides shared vocabulary for agreement work. That vocabulary includes recipient roles and signing order, meaning the part each recipient plays and the sequence in which people sign. It also includes the confirmation wording required before anything that emails a signer or destroys data, so those two kinds of action are meant to be preceded by a confirmation. Sending and routing agreements for e-signature are things the Propper plugin as a whole is listed for, while this particular skill defines the terms and the required wording.